`sk-ant-oat01-` is the prefix of the `access_token` that Anthropic returns from a successful Workload Identity Federation exchange of a JWT-SVID. A JWT-SVID is the signed JSON Web Token that SPIRE or another SPIFFE implementation issues to a workload. The workload presents it to Anthropic's token-exchange endpoint, and the prefixed token in the response is the Anthropic access token for the Claude API.